**Q: Am I right that blue numbers in a sheet from the comps-analysis skill are typed-in inputs and black ones are calculated?**

Yes, under the default formatting. The comps-analysis skill in Anthropic's anthropics/financial-services repository tells Claude to use blue text for hardcoded inputs and black text for formulas in the data rows of a comparable company analysis. A hardcoded input is raw data entered as a value, such as revenue or EBITDA. A formula cell derives its value from other cells, as a gross margin written `=E7/C7` does.

The blue and black convention belongs to the skill's optional defaults, so a user's explicit formatting preferences or an uploaded template can replace it.